**Q: There's a CronJob called `mcp-tunnel-cert-renew` in our cluster. What is it, and does it matter if its Jobs fail?**

It belongs to the Helm install of your Claude Enterprise MCP tunnel stack, and it runs the server certificate renewal. With the setup token or "Your own CA" option, the daily renewal signs a new certificate with the install's certificate authority (CA) when 30 days or less remain.

Failures matter, so alert on this CronJob's failed Jobs. An expired server certificate makes requests through the tunnel fail, and the expiry warning on the tunnel's page in claude.ai doesn't cover that certificate. For an install with another install name, that name replaces `mcp-tunnel` in steps and commands.